An hourly prompt to sign in again, a resumed session that failed on its first message, and an SSO sign-in that broke behind a corporate proxy intercepting secure traffic were three problems in Claude Desktop third-party (3P) deployments. The hourly prompt came from expired SSO tokens not refreshing automatically. All three were Bedrock issues, and the release that fixed them on 2026-06-05 was v1.11187.4.